A podcast hosting service has a checked callback and a one-time code, but still no idea who the user is. In Sign in with Claude (beta), the back end trades the code for an ID token, a signed JWT about the user, so that token never passes through the browser. No SDK covers `auth.claude.com`; this Python example uses `httpx`:

```python
response = httpx.post(
    "https://auth.claude.com/v1/oauth/token",
    json={
        "grant_type": "authorization_code",
        "code": code,
        "code_verifier": stored["code_verifier"],
        "redirect_uri": REDIRECT_URI,
        "client_id": CLIENT_ID,
        "client_assertion_type": "urn:ietf:params:oauth:client-assertion-type:jwt-bearer",
        "client_assertion": Path(os.environ["CLIENT_ASSERTION_FILE"]).read_text().strip(),
    },
)
```

Here `stored["code_verifier"]` is the PKCE value saved in the browser session when sign-in began. The client assertion is a short-lived JWT from the service's identity provider, read fresh from its file. A public client omits both assertion fields, and an app with a client secret sends `client_secret` in their place.